Six categories of item commonly come up when reported EBITDA is normalized for a data pack. Related party adjustments and asset sales or impairments are two of them. Legal settlements and litigation, acquisition-related costs, stock-based compensation and restructuring charges are the other four. The list appears as "Common Adjustments to EBITDA" in datapack-builder, a skill for building Excel data packs that ships in the investment-banking plugin of Anthropic's financial-services GitHub repository.